Midway through a rollback, the developer of a language-tutoring agent is scripting how to revive servers that autoscaling normally manages and that were stopped for the job. She has two questions: what to do if the first attempt fails, and whether a dip in server count at the end signals trouble.

For self-hosted Claude Managed Agents on Kubernetes, stopped autoscaled servers (after an upgrade, rollback or restore) come back with two consecutive runs of the server's `helm upgrade` command. Run one carries extra options:

```bash
--set server.autoscaling.enabled=false --set server.replicas=2
```

Should it fail, every retry keeps those options. When the servers are ready, run two drops the options and autoscaling resumes. The number of servers briefly falls to one at that point, which is part of the procedure. If Helm reports a conflict, apply the fix for `.spec.replicas` conflicts.